**Q: I already said yes to the run sheet. Does that let Claude submit the payroll in Gusto for me?**

It doesn't. The payroll-prep skill in Anthropic's Small Business plugin tells Claude to stage the run, meaning set it up without submitting, tell the owner it is ready in Gusto, and let the owner press submit. Submitting because the owner approved the run sheet is listed as a mistake. Once direct deposit is submitted it is very hard to reverse, and the reversal itself is visible to the employee. The gap between staging and submitting is the last place an error can be caught for free, and Claude is told to give the owner that reason.